"After each tool result, reflect on what it shows and plan your next step before you act." That sentence asks a tool-using agent, for instance one on Claude Haiku 5.5, to consider what came back before making another call. A developer who prefers to leave effort unchanged can use it when the agent rushes. It belongs in the system prompt, and the behavior it encourages, reasoning between one tool call and the next, is interleaved thinking.